A 400 error that appears after adding prompt caching to a Claude API request with tool search can come from placing the cache breakpoint on the wrong tool. The API refuses a tool definition that has both `cache_control` and `defer_loading: true`, the setting that holds a tool back until a search finds it. To fix the request, remove `cache_control` from the deferred tool and attach it to a tool that is not deferred.